**Two admins plus an automated policy all act on our Claude Enterprise increase requests. What happens when a deny lands on something that's already been decided?**

The result depends on the earlier decision. In the Spend Limits API, `POST /v1/organizations/spend_limit_increase_requests/{id}/deny` is idempotent on the `denied` status: if the request was already denied, you get a 200 along with the existing resource. If it was already approved, the endpoint rejects the attempt.

That difference lets your automation separate a repeat of the same decision from a conflict, such as an admin having approved the member's request for a higher spend limit first. Denying requires an Enterprise Admin API key with `write:spend_limits`, and the API is available to Claude Enterprise organizations only.